A recipe site built in Ruby shows Claude's meal plans live as they are written, then saves each finished plan. The developer has been gluing the pieces into a string by hand and setting a flag to track when the reply is over.

The Claude API Ruby SDK does that bookkeeping itself. On a stream returned by `client.messages.stream`, the method `stream.accumulated_message` waits for the end of the stream and returns the accumulated message, meaning the full message assembled from the streamed pieces.

```ruby
stream = client.messages.stream(
  model: :"claude-opus-5-6",
  max_tokens: 64000,
  messages: [{ role: "user", content: "Plan three vegetarian dinners" }]
)

stream.text.each { |text| print(text) }

message = stream.accumulated_message  # waits for the end of the stream
```

After that last line, `message` holds the completed response, with its `content` blocks and its final `usage`. The live display with `stream.text` comes first, because it yields nothing once the stream is consumed.